**Q: How does Claude Cowork get at our Zendesk tickets when it's synthesizing feedback? And do I have to hook up Google Drive as well?**

You add a connector, the link that lets Claude work directly with one of your systems, for each tool you want Claude to use. You control the permissions and access. For feedback synthesis, Zendesk is added as a custom connector, which lets Claude read support tickets and their tags so the product team hears what customers are saying verbatim. Google Drive is an optional connector, so the workflow doesn't require it.